"Pick a New Axis" is Intuition Pump #5 in the Intuition Pumps reference of the scientific-problem-selection skill, part of Anthropic's Bio-Research plugin. An intuition pump is a systematic prompt for generating research ideas. This one observes that scientists almost always use time as the x-axis for dynamic processes and asks what other coordinate could be used. The question put to the user is "What non-temporal coordinate could reveal new biology in your system?" Its example replaces time with "infection progression" markers, which makes it possible to monitor asynchronous cells.